**Q: First semester in clinic, and I've been handed a case with no idea where to begin the research or the memo. What does Claude for Legal's legal-clinic plugin offer?**

Three commands handle research and drafting. `/legal-clinic:research-start` gives you a research roadmap made up of statutes, case law and search terms. `/legal-clinic:memo` produces an analysis memo scaffolded on IRAC (issue, rule, application, conclusion), and it flags the research gaps. For a first draft of a common clinic document, use `/legal-clinic:draft`. Anthropic's Claude for Legal repository states that every output from its plugins is a draft for attorney review, not legal advice or a legal conclusion, and that applies to all three commands.